The operations portal at a chain of veterinary clinics needs a screen where staff pick a clinic name from a dropdown and attach it to a Claude project. The developer wants to know how many calls the backend has to wrap.

The answer is six. Project tags pair a tag key ("clinic") with a value ("Riverside"), and the Claude Admin API manages them in beta with the header `ce-project-tags-2026-10-09`. All paths are under `https://api.anthropic.com/v1/organizations/apps`:

```text
List Project Tag Keys     GET  /project_tag_keys
Get Project Tag Key       GET  /project_tag_keys/{project_tag_key_id}
List Project Tag Values   GET  /project_tag_keys/{project_tag_key_id}/values
Add Project Tag Value     POST /project_tag_keys/{project_tag_key_id}/values
Get Project Tags          GET  /projects/{claude_project_id}/tags
Update Project Tags       POST /projects/{claude_project_id}/tags
```

List Project Tag Values fills the dropdown, and Add Project Tag Value registers a newly opened clinic. Get Project Tags shows what a project carries now, while Update Project Tags saves the staff member's choice.